**Q: I've been a patent attorney for years but I'm new to Claude, so bear with me. If I add the Solve Intelligence plugin, what kinds of jobs can I actually hand over?**

The Claude marketplace listing for Solve Intelligence names four kinds of request. You can ask Claude to find prior art or infringing products. You can have it conduct legal research. Mapping claims to standards is the third, and the plugin's search coverage includes SEP technical standards. Finally, you can ask Claude to analyse or draft patent documents. These are the listing's own claims about the plugin, which it describes as a connection to Solve Intelligence for patent workflows directly in Claude.